A plain `for` loop is enough to visit every row of a Claude Enterprise cost report in Python, with no paging code, since the SDK fetches all pages for you. You supply a start, an end, the grouping values and a limit (1000 here).

```python
client = anthropic.Anthropic()

rows = client.beta.organization.analytics.cost.list(
    starting_at="2026-11-01T00:00:00Z",
    ending_at="2026-12-01T00:00:00Z",
    group_by=["claude_project_id", "tags.claude_project[cost_code]"],
    limit=1000,
)

for row in rows:
    print(row.group.claude_project_id)
```

The method behind this is `client.beta.organization.analytics.cost.list`, which serves the Usage and Cost Analytics API's beta report by claude.ai project and project tag, a label such as `cost_code` on a project.